**Converting a JavaScript call to typed TypeScript with `@anthropic-ai/sdk`**

A project that already calls the Claude API from JavaScript keeps the same dependency when it moves to TypeScript. The Anthropic TypeScript SDK is one npm package, added with `npm install @anthropic-ai/sdk`, and it serves both languages. The compiler must be TypeScript 5.0 or newer.

First, move the request into its own constant and annotate it. `Anthropic.MessageCreateParams` describes what `client.messages.create()` accepts, including `model`, `max_tokens` and `messages`. `Anthropic.Message` describes what the call resolves to.

```typescript
const client = new Anthropic();

const params: Anthropic.MessageCreateParams = {
  max_tokens: 1024,
  messages: [{ role: "user", content: "Name three prime numbers." }],
  model: "claude-opus-5-6"
};
const message: Anthropic.Message = await client.messages.create(params);

for (const block of message.content) {
  if (block.type === "text") {
    console.log(block.text);
  }
}
console.log(message.usage);
```

The constructor above takes no arguments because `apiKey` falls back to `process.env["ANTHROPIC_API_KEY"]`. One kind of key needs more: a personal or service account key scoped to the organization also requires the workspace ID, sent in the `anthropic-workspace-id` request header.

Next, look at how the old code read the reply. The `content` field is an array of blocks rather than a string, so the loop checks each block's `type` and reads `text` from the blocks whose type is `"text"`. The last line prints `usage`, which reports the exact `input_tokens` and `output_tokens` of this request.

No hand-written interfaces are needed for the rest of the conversion. Every request parameter and response field has a definition in the library, and most modern editors display the docstring when you hover over a method, parameter or field.